# Worked example: two upload failures in Claude Code

A developer runs `/code-review ultra` in Claude Code to start an ultrareview of a branch, which uploads the repository for review in the cloud. Claude Code refuses:

```text
Not uploading this working tree: core.ignoreCase (which decides whether .gitattributes patterns match file names regardless of letter case) is set in <file>. The upload can’t follow that setting, so a file git changes before storing it (to encrypt it, for example) could be uploaded unchanged. Move the core.ignoreCase line into this repository’s .git/config or directly into your ~/.gitconfig, then retry.
```

Nothing has left the machine, because Claude Code uploads nothing when it can't follow a setting that determines which attribute rules apply. `core.attributesFile` and `attr.tree` trigger the same refusal, each with its own fix.

The file in the message is loaded through an `includeIf` directive whose condition doesn't match this repository. Claude Code can name such a file anyway, and the same holds for `include`. The developer follows the final sentence, moves the `core.ignoreCase` line directly into `~/.gitconfig`, and retries. The repository's `.git/config` would have been the other valid destination.

Later, the developer starts a cloud session from the local repository and sees `Could not upload repo bundle (<error>)`, followed by "The GitHub App preflight failed transiently." The first move this time is a rerun after a moment, since a passing GitHub check lets the session start from a GitHub clone despite the failed upload. Had retries kept failing, the developer would have read the cause at the start of the message and, if it was fixable, fixed it so the session could start from the local repository.